Attaching or detaching External Storage on an Anthropic workspace does not happen at the moment of the Terraform apply; it takes effect some time afterward. To detach, give the member the value `{ internal = {} }`, except that under zero data retention `safeguards_storage` takes `{ none = {} }`. To attach, give it an `external` value:

```terraform
transcripts_storage = { external = { external_storage_id = "estrg_..." } }
```

`safeguards_storage` accepts the identical shape, and one member can be set without the other. Both sit in `inference_data_privacy` on `anthropic_beta_workspace`, in the public beta Anthropic Terraform provider.